Artifacts and custom visuals in Claude differ mainly in persistence. Artifacts are persistent and shareable from the start. Custom visuals, the diagrams and charts Claude renders inline in a response (in beta on web and desktop), help with thinking in the moment and stick around only if the user chooses to keep them. For something persistent, such as a tool, an app or a document to share, the user should ask Claude to create an artifact instead.